The MCP Server Evaluation Guide in Anthropic's mcp-builder skill offers seven tips for creating quality evaluations of an MCP server. First, think hard and plan ahead before generating tasks. Second, parallelize where the opportunity arises, to speed up the process and manage context. Third, focus on realistic use cases that humans would actually want to accomplish. Fourth, create challenging questions that test the limits of the server's capabilities. Fifth, ensure stability by using historical data and closed concepts. Sixth, verify answers by solving the questions yourself with the server's tools. Seventh, iterate and refine based on what the process teaches.